A team running an inventory service keeps finding double-decrement bugs after releases, and they want their coding agent to call in a reviewer that hunts only for race conditions. Claude Managed Agents (beta) supports this with a multiagent session, where a coordinator agent delegates to other agents. The specialist needs no special type: it is an ordinary agent with its own name, description, model, system prompt and tools. Create it first, because the coordinator's `multiagent` roster refers to it by `.id`. In Python:

```python
reviewer = client.beta.agents.create(
    name="Concurrency reviewer",
    description="Read-only reviewer for race conditions. Give it changed file paths.",
    model="claude-sonnet-5-6",
    system="Review only the files you are pointed at.",
    tools=[{"type": "agent_toolset_20260401",
            "default_config": {"enabled": False, "permission_policy": {"type": "auto"}},
            "configs": [{"name": n, "enabled": True} for n in ("read", "glob", "grep")]}],
)
```

When creating the coordinator afterwards, put `reviewer.id` in `predefined_agents` under `subagents`.